**Context window of Claude Opus 5.6**

The context window on Claude Opus 5.6 is 1M tokens, and a Messages API request needs no beta header to get it. Claude Opus 4.5 and Claude Opus 4.1 have a 200k-token window, so an application migrating from either of those models to `claude-opus-5-6` gains a window five times as large.